**Case study: slow answers and a rising token count on Claude Opus 4.6**

**Situation.** An internal coding assistant moved to Claude Opus 4.6 with thinking turned on, a high `effort` setting, and its old system prompt intact. Small requests now triggered wide context gathering and long deliberation.

**Finding 1: the prompt pushed a model that needed no push.** Claude Opus 4.6 explores more upfront than previous models, particularly at higher `effort`. That early work often improves the final result, but the model might collect extensive context or follow several research threads unasked. The old prompt contained two lines written to encourage thoroughness:

```text
Default to using [tool].
If in doubt, use [tool].
```

The second line causes overtriggering and was deleted, since tools that undertriggered on earlier models are likely to trigger appropriately now. The first became targeted guidance:

```text
Use [tool] when it would enhance your understanding of the problem.
```

**Finding 2: extensive thinking.** Claude Opus 4.6 might think at length, inflating thinking tokens and delaying responses. The team added a commitment instruction:

```text
When you're deciding how to approach a problem, choose an approach and commit to it.
Avoid revisiting decisions unless you encounter new information that directly
contradicts your reasoning.
```

Lowering `effort` remained the fallback, as it reduces overall thinking and token usage.

**Finding 3: no hard limit existed.** The team had treated `effort` as a budget. It guides thinking depth and promises no token count. The real ceiling is `max_tokens`, which bounds thinking and response text combined. They set it high enough for both and began logging responses that ended with `stop_reason: "max_tokens"`, the value returned at the cap.